**The Compliance API Activity Feed keeps six years of data, so an org-restricted key can page back to login copies from mid-2026, right?**

Retention and copying are separate matters. Activities are kept for 6 years, but the copies that the feed makes for linked organizations were not created retroactively. No activity dated before December 2026 has a copy, and there is no backfill that would add one.

A key restricted to one organization will therefore find copied sign-ins, sign-outs, failed sign-ins and security setting changes only from December 2026 onward, however far back it pages. For earlier dates, look for the originals recorded for the parent organization: use a parent organization key and omit the `organization_ids[]` filter.